**Updating my Workspace on the Claude API gives `storage_profile_still_required`. Can I detach the old storage and try again?**

That depends on what the old storage was used for. The beta Update Workspace endpoint (POST `/v1/organizations/workspaces/{workspace_id}`) returns this HTTP 400 code when the storage in your request is bound to a different user profile from either of these:

- storage that the Workspace has attached
- active or draining storage that the Workspace once had for safeguards data, meaning the data that Anthropic's safeguards systems retain for it

If the conflicting storage serves the Workspace only for transcripts, detaching it clears the error. If the conflict is with safeguards storage, detaching changes nothing about the error, and you need to use a new Workspace instead.